Sanjay is writing a nightly job that copies people from his travel agency's customer records into Zoom's call centre directories. The job first looks through who is already there, then adds, edits or removes entries. He assumes one read permission will do.

The granular scopes reference in the Zoom plugin, part of Anthropic's knowledge-work-plugins repository, says otherwise. In Zoom Contact Center, address book contacts use the resource `address_book_contact` and address book units use `address_book_unit`. Each takes the actions `read`, `write`, `update` and `delete` in its granular OAuth scopes, the per-endpoint permission strings, as in `contact_center:write:address_book_contact:admin`.

Listing needs separate scopes:

```
contact_center:read:list_address_book_units:admin
contact_center:read:list_address_book_contacts:admin
```

Sanjay's first step, listing existing contacts, uses the second of these. Fetching a single contact uses `contact_center:read:address_book_contact:admin`.